**Administrator's note: governing claude.ai skill sync in Claude Code**

Members of an organization receive skills from their claude.ai accounts without configuring anything. Claude Code loads them in Cowork sessions, in cloud sessions, and in terminal sessions signed in with a claude.ai account. What arrives includes skills the organization provides in claude.ai settings, skills a member creates or turns on, and Anthropic's built-in skills such as `pdf` and `xlsx`. Three organization-level controls affect this.

*The sync key.* `syncClaudeAiSkills`, set to `false`, stops the account's skills from downloading in a machine's terminal sessions. A member can put it in user settings, and the organization can put the same key in managed settings:

```json
{
  "syncClaudeAiSkills": false
}
```

*The claude.ai setting.* Turning off **Plugins and skills** on claude.ai stops syncing for everyone. It also acts on skills that are already on disk: they stop loading and are moved to a `.trash/` folder. Members can recover files from that folder only until Claude Code deletes them.

*The plugin lock.* If managed settings lock skills to plugin sources, terminal sessions do not sync claude.ai skills. The `CLAUDE_CODE_SYNC_SKILLS` environment variable does not override this, since the block holds with or without it.

One launch option produces the same result as the plugin lock and is worth checking in shared wrapper scripts. A terminal session started with a `--setting-sources` list that leaves out `user` does not sync either, regardless of `CLAUDE_CODE_SYNC_SKILLS`.